**Add > Upload plugin for recipients outside your organization**

**Add > Upload plugin** is how a person in another organization, or on a personal plan, adds a Claude plugin that someone sent them as a file. The author sends either the `.plugin` file or a zip of the plugin, and the recipient uploads it. The result is a separate plugin on the recipient's own account. This route exists because **Share** reaches only members of the author's own organization.